The Compliance API session endpoints for Claude Enterprise organizations, both local (sessions on users' machines) and remote (sessions in the cloud), use pull delivery: you query and export transcripts over HTTPS. Anthropic hosts the infrastructure, and your existing Compliance Access Key is all the setup they need. OpenTelemetry logging, the alternative available for Cowork and Claude Code, uses push delivery and streams data to your OTLP collector. An admin must configure an OTLP endpoint and content-capture settings, and your organization runs both the collector and the storage.